Log lines from a dozen helpers landed in a single file when a real-estate portal, written in PHP, had an agent write descriptions for new listings. The developer had named each log file after the helper's name, and many helpers turned out to share one.

That is expected in a workflow run on Claude Managed Agents (beta). A run executes a program the agent wrote to coordinate many agents, each in its own session thread, and several threads of one run can have the same `agent_name` (`agentName` in the PHP SDK). The name therefore can't serve as a unique key.

The field that tells threads apart is `session_thread_id`. The PHP SDK calls it `sessionThreadID`, Java calls it `sessionThreadId`, and C# and Go call it `SessionThreadID`. Status events from a run's threads name their thread in this field, so one log file per thread ID keeps the output separate.